**Q: Got `ProcessTransport is not ready for writing` from the Claude Agent SDK. Sounds like a startup bug. Which feature is it really tied to?**

File checkpointing. The wording doesn't mention checkpoints, but the Claude Agent SDK groups `ProcessTransport is not ready for writing` with its file checkpointing problems, and that feature's troubleshooting guidance is where it's covered.

Four other symptoms sit in that same group:

- The error `No file checkpoint found`
- The error `File rewinding is not enabled`
- Checkpointing options that aren't recognized
- User messages that have no UUIDs

For any of these five, begin with how your application uses file checkpointing rather than with the CLI startup errors.